**Permission mode** is a setting that some Claude message boxes have, and it affects whether Claude asks before changing files through the Google Drive connector. To approve each change yourself, select **Manual**. The option can also be labeled **Manually approve**. In Claude for iOS and Android, select **+** to find **Permission mode**. Check it before you ask for a change, because new conversations can start in **Auto**, where Claude can make changes without asking first.